Grace inherited a Linux workstation from a departing researcher and has no idea how Claude Code was set up on it, or whether it was. She wants to see if the recommended native install is present.

On macOS and Linux, this command shows what is at the native installer's location:

```bash
ls -la ~/.local/bin/claude
```

A symlink into `~/.local/share/claude/versions/` means the native install is there. The path can also hold a custom launcher that someone wrote. `No such file or directory` means there is no native install, so Grace installs Claude Code unless it was installed another way, such as with npm, Homebrew or a Linux package manager.

One more comparison matters. If the file exists but `which -a claude` lists neither it nor `~/.local/share/claude/bin/claude`, she should verify her PATH, the directories her shell searches for programs.